**Velocity and the Velocity for Shopify Plugin**

Two products carry the Velocity name, and they are easier to understand when taken one at a time.

The first is Velocity itself. According to its listing in the Claude marketplace, Velocity is a Shopify app built for B2B (business-to-business) brands that sell through sales reps. The listing also says that the app calculates commission on every order. A commission, in this sense, is the payment a rep earns on a sale.

The second is Velocity for Shopify, a plugin listed in the Claude marketplace. The plugin is a way to manage what is held in Velocity for a given Shopify store. The listing names four areas that it manages:

1. Sales reps
2. Teams
3. Customer ownership
4. Commissions

These areas match the business that Velocity is described as serving. A brand that sells through reps has people who do the selling, teams of those people, customers who are assigned to particular reps, and commissions that result from orders.

Under "What's included," the listing shows one item: a connector named Velocity, which connects to `api.velocity.shop`. The page also carries an "Add to Claude" link. The names are therefore layered. Velocity is the Shopify app, Velocity for Shopify is the plugin for Claude, and the connector inside the plugin is again called Velocity.